One session on a Claude Code self-hosted runner may have the built-in `gh` while another on the same image has none, because Anthropic decides per session whether Anthropic-managed git serves it. The built-in `gh` applies to images without the GitHub CLI that run v2.1.287 or later. To confirm that a session received it, find the session's `[runner:session] governed git ACTIVE` log line and check for `gh_path_shim=true`. Self-hosted environments are a public beta on Team and Enterprise plans.